**Which headers can accompany a request for session events**

A client listing the events of a Managed Agents session may attach three optional headers to its request on the Claude API. One takes an array of `AnthropicBeta` values and is named `anthropic-beta`. The other two take plain strings: `anthropic-version` and `anthropic-workspace-id`. The request in question is the beta List Events call, sent as `GET /v1/sessions/{session_id}/events` with the session's identifier in the path.